The admin portal of a moving company is written in PHP, while its background jobs run on Java. Both remove service keys that Claude calls from Slack, and both should show a confirmation naming exactly what was removed. A developer copied a property name from the Java job into the PHP code, not noticing that the capitalization differs.

Those keys are credentials on a Claude Tag Bundle, deleted through the Claude Tag API, which is in beta for Claude Enterprise organizations only. The delete response carries the removed credential's ID in `bundle_credential_id`, which is also how the Python SDK exposes it. Other SDKs spell it their own way: `bundleCredentialId` in Java, `bundleCredentialID` in PHP, and `BundleCredentialID` in both C# and Go. The PHP portal therefore needs an uppercase `ID` at the end, where Java writes `Id`.